Three kinds of context help an AI coding tool diagnose a problem: complete error information, meaning the full message, the stack trace and the triggering action; the environment, meaning operating system, language versions, framework details and dependencies; and the relevant file contents, whether code, configuration or data. Anthropic's guide to scaling agentic coding across an engineering organization asks for all three because a report like "this isn't working" leaves the AI too little to work with.